Order matters for Transcripts on the beta Enterprise Frontier Safeguards with Claude Models on Google Cloud (Anthropic managed). One setting should be on before the workspace's first request and remain on afterward, because turning it on late may still leave earlier requests without a Transcript. Verify it at platform.claude.com/data-controls/compliance, the Compliance page of the Claude Console, where the toggle is labeled **Compliance API**.